**Comparison: cautious and favorable cases in the TechStart Inc sample report**

The sample report `hiring_decision.md`, kept in the chief of staff agent folder of anthropics/claude-cookbooks, tests a plan to hire three senior engineers under several sets of assumptions. TechStart Inc is fictional, and the numbers are sample data.

**Runway cases.** The report defines net burn as monthly gross burn less monthly revenue, and runway as cash in bank over monthly net burn. After hiring, cash is reduced by the one-time hiring costs before it is divided by the new net burn.

| Case | Assumption | Result |
|---|---|---|
| Conservative | No revenue growth | 32.9 months, down from 42.6 |
| Growth projection | 15% month-over-month growth, compounding | Break-even stated as November 2024 |

The growth case runs month by month with columns for revenue, net burn and cumulative cash. Net burn falls from $256,500 in July 2024 to $6,706 in November and reaches -$80,788 in December.

**Payback cases.** The ROI analysis applies a 1.5x senior-versus-junior productivity multiplier to estimate capacity gain, then describes three revenue scenarios: accelerated product development (A), technical debt reduction (B) and churn-reducing quality improvements (C). Each payback period is the $909,000 first-year investment divided by annual impact.

| Case | Annual impact | Payback period |
|---|---|---|
| Conservative (A only) | $144K | 6.3 years |
| Moderate (A + C) | $288K | 3.2 years |
| Optimistic (All) | $444K | 2.0 years |

**Outcome.** The report recommends conditional approval, with hires staggered and tied to milestone-based gates to manage risk. It ranks one hire per month as the best risk-adjusted approach, because that pace spreads one-time costs, shrinks the initial burn increase, improves integration quality and lowers risk.